**Q: First project with Claude here! I picked Claude Haiku 4.5 and expect about 10 million input tokens and 2 million output tokens a month. What am I looking at?**

Without prompt caching, that is $20 a month. Claude Haiku 4.5 costs $1 / MTok for base input and $5 / MTok for output, where MTok means one million tokens. Ten million input tokens cost $10, and two million output tokens cost another $10.

If you use the prompt cache, three more rates apply to Claude Haiku 4.5. Writing a prompt prefix to the 5-minute cache costs $1.25 / MTok, writing it to the 1-hour cache costs $2 / MTok, and cache hits and refreshes (reading the prefix back, which also refreshes it) cost $0.10 / MTok. All prices are in USD.